Sometimes one past opportunity stands out from a list of similar deals as the closest match to the current one, and a rep wants to understand it thoroughly. In the same conversation where the comparables appeared, the rep can ask Claude to retrieve that deal's complete CRM record. The request can list every note, the sequence of activities, the people who took part, movement from stage to stage and the terms of the final contract.